A retry wrapper surrounds every step in the provisioning script for a cycling magazine's photo-caption agent: on failure, wait and run the same command again. For one kind of step, that logic needs an exception.

With self-hosted Claude Managed Agents on Kubernetes, a first `helm install` that fails has to be cleaned up. Run `helm uninstall` for that release, and only then install again. The install has two releases, `cma-server` for the server and `cma` for the sandboxes:

```bash
helm install cma-server kubernetes/server/chart --namespace cma-server -f cma-server-values.yaml --wait
helm install cma kubernetes/chart --namespace cma -f cma-values.yaml --wait
```

The magazine's developer changes the wrapper so that a failed first install stops the script. He then uninstalls the release that failed, fixes the cause, and reruns its install command.